# Memo to the internal tools help desk: tickets about refused plugin uploads

Teams have started publishing new builds of their Claude Enterprise plugins with the Plugins API, using `POST /v1/organizations/plugins/{plugin_id}/versions`. When a ticket says the upload was refused, ask these questions in order.

**Which key and which fields?** The request needs an Enterprise Admin API key carrying `write:plugins`. Its body uses `files[]` and `release_notes`, just as plugin creation does.

**Who owns the plugin?** Versions can be added only to plugins the organization owns. A `403` is the answer for a member-owned plugin.

**What kind of marketplace is it in?** Only a `manual` marketplace accepts these uploads. A plugin in a marketplace synchronized from Git gets `400`, and the team should make the change in the repository.

**Did someone rename the plugin in the manifest?** The manifest's `name` has to equal the plugin's `name`. An archive that says `sales-kit`, sent to the plugin `sales-toolkit`, gets `400` until the manifest is corrected.

**Would the files pass as a new plugin?** A version is held to the upload requirements for plugin creation. A violation is another source of `400`, and a request body above 200 MB gets `413`.

**If the status is `409`, is there an `error_code`?**

- With none, the plugin is busy with another upload or a change of served version. Tell the team to try again shortly.
- With `skill_name_taken`, the plugin sits in the library marketplace and the new version introduces a skill whose name an organization skill has. The team can rename its skill, or the organization skill can be removed in claude.ai.

Since several causes share `400`, the status alone does not settle a ticket. Collect the marketplace type and the manifest `name` too.